**Q: We push a `com.anthropic.claudecode` profile to our Macs, and it has a `cleanupPeriodDays` value nested under `Settings`. I assumed nothing under there takes effect. Safe to leave?**

That assumption stopped being true, and leaving the value can destroy data. In Claude Desktop v19.9903.0 (2026-12-10), Claude Code on macOS began applying settings under `Settings` in a `com.anthropic.claudecode` profile. A `cleanupPeriodDays` in that location permanently deletes older Code conversations. For that reason, administrators were told to remove it before computers updated to v19.9903.0. If some of your Macs are still on an earlier version, take `cleanupPeriodDays` out of the profile before they update. Review whatever else sits under `Settings` as well, since those settings now apply.